**Null token crash in my batch handler**

*`resumption` enabled on every request. Handler reads the token on anything that looks cut short. Crashed on a result with none. Why?*

Enabling Resumable Messages (beta) on a request in Claude's Message Batches API makes a token possible, not certain. A request can stop early without one, and a refusal in a batch never has a resumption token. Guard the read: use `token` only when the `succeeded` result's message has `resumption` in `stop_details` and its `type` is `available`. Give the other cases their own branches, one for early stops with no token and one for refusals, which are retried as refused batch requests instead of being resumed.